# Forum thread: "The Go struct has no field for what I want to send"

**Question.** I call the Claude API with the Anthropic Go SDK. I want to include a body field that `anthropic.MessageNewParams` doesn't define, and later I may have to reach a path that has no typed method. Should I drop down to `net/http`?

**Accepted answer.** You can stay with the SDK. Its types describe the documented API, but undocumented endpoints, parameters and response properties remain reachable.

For the extra field, add `option.WithJSONSet` to the call. It takes an sjson path first and the value second:

```go
message, err := client.Messages.New(context.TODO(), anthropic.MessageNewParams{
	MaxTokens: 1024,
	Messages: []anthropic.MessageParam{
		anthropic.NewUserMessage(anthropic.NewTextBlock("Name three sorting algorithms.")),
	},
	Model: anthropic.ModelClaudeOpus5_6,
},
	option.WithJSONSet("some.json.path", map[string]string{"my": "object"}),
)
```

What you are passing there is a `RequestOption`, a closure from the `option` package that mutates a `RequestConfig`. Such options go either on one call, as above, or on `anthropic.NewClient()`. As an illustration of the two levels, `option.WithHeader("X-Some-Header", "custom_header_info")` on the client reaches every request, and the same header set on a single call overrides it for that call.

For the untyped path, use `client.Get`, `client.Post` or another HTTP verb method:

```go
var (
	params map[string]any
	result *http.Response
)
err := client.Post(context.Background(), "/unspecified", params, &result)
```

**Follow-up.** Do I lose my retry settings that way?

**Reply.** No. The verb methods respect the `RequestOptions` on the client, retries included. You also have a choice of types. `params` accepts an `io.Reader`, a `[]byte`, anything `encoding/json` can serialize, or an SDK "...Params" struct. `result` accepts a `[]byte`, an `*http.Response`, anything `encoding/json` can deserialize, or a model from the library.